After a conference talk, the lead of a penetration-testing consultancy asks her developer to try Claude Mythos 5.1 in their report-writing tool, and to find out whether it needs a bigger budget than Claude Fable 5.1.

The budget stays the same. Claude Mythos 5.1 offers the same capabilities as Claude Fable 5.1 and shares its specifications and pricing: a 1M-token context window, 128K tokens of maximum output, $10 per million input tokens and $50 per million output tokens.

Access is what differs. Claude Mythos 5.1 is offered only to organizations verified through Anthropic's verification programs, one of which is the Cyber Verification Program. The consultancy has two ways to request it: apply to the program that covers its use case, or contact its account team at Anthropic, AWS, or Google Cloud.